**Where does the half-written reply live in Python?**

*New to Claude Managed Agents. Text fragments are arriving on my stream, and I can't tell what structure I'm supposed to collect them in. A plain string?*

Use a dictionary of snapshots. With event deltas (beta live previews), the Python SDK helper `accumulate_managed_agents_event` takes two arguments, the previous snapshot and the new event. It folds each `event_start` or `event_delta` into an `agent.message` snapshot. Storing those snapshots is your job, in a map keyed by event ID:

```python
previews: dict[str, BetaManagedAgentsAgentMessageEvent] = {}
```

Each snapshot is temporary. The buffered `agent.message`, emitted once the model request that produced it completes, replaces it and is the authoritative record. The server might shed deltas under load, so a snapshot may hold only the beginning of the text.